# Five Mistaken Beliefs About Self-Hosted Memory Stores

Claude Managed Agents (beta on the Claude API) can run sessions in sandboxes you host, and those sessions can use memory stores, the lasting file collections an agent reads and edits. Several assumptions about this combination turn out to be wrong.

**"Self-hosted sessions attach stores through a separate API."** They attach them the same way cloud sessions do. Name the stores in `resources` at session creation, or `Resources` in C# and Go. One session takes at most 8.

**"Anthropic places the files in my sandbox."** That holds for cloud environments only. In a self-hosted environment the job belongs to your worker, the process that claims and runs sessions: it downloads each store and syncs the agent's changes back.

**"Any operating system will do."** A POSIX filesystem is required. The worker needs `O_NOFOLLOW` when opening memory files, so Windows hosts are unsupported.

**"A broken mount always produces an error event."** On a Mac that was never given a usable `/mnt/memory`, the worker is unable to create the store's directory and fails the work item. The session just remains idle, and no error event appears.

**"Hosting the sandbox myself means zero data retention."** Managed Agents is not eligible for zero data retention (ZDR). The single exception is self-hosted Managed Agents under Legacy ZDR. Sessions are stateful resources, and their transcripts persist until you delete them.